**Can the Claude API fail on a too-large image instead of shrinking it?**

*I've shipped a pipeline that asks Claude for pixel positions. I want a loud failure when an image is too big, not a silent change.*

Yes. An image that exceeds the model's resolution limits might be resized before Claude processes it, and that can make text less legible. To get an error in place of the resize, mark the `image` content block with `"oversized_image": "error"`, which you set through the block's `transformations` field. This matters for coordinate workflows like yours, because Claude's coordinates refer to the image after resizing. You can also take control earlier by pre-resizing your images, cropping them, or doing both before you send them.